**Is there a standalone AWS package for Python or Rust that I should be searching for to use Claude Platform on AWS?**

You don't need one. In both languages, support is an `aws` option on the main `anthropic` package.

Python uses an extra, which provides the `AnthropicAWS` class:

```
pip install -U "anthropic[aws]"
```

You then write `from anthropic import AnthropicAWS` and construct `AnthropicAWS()`.

Rust uses a Cargo feature:

```
cargo add anthropic --features aws
```

The client is built with `anthropic::platforms::aws::Client::from_env()?`.

This differs from TypeScript and C#, which have dedicated packages. Claude Platform on AWS needs a region and a workspace ID with no default for either, so set `AWS_REGION` and `ANTHROPIC_AWS_WORKSPACE_ID` before building from the environment.